**Handing a patient gardener's chat to another cloud**

An app that diagnoses houseplant problems holds long conversations through the Claude API. The company is moving its traffic to Microsoft Foundry, and hundreds of chats are still open. Their stored histories contain the reasoning from earlier replies, and the developer wonders whether carrying it across will waste money.

Those stored pieces are thinking blocks, summaries of the work Claude does before it answers. They can be sent to another platform or to another Claude model, and they should go unchanged, with no editing or trimming. When the model on the receiving end can't read a block, the API drops it and leaves it off the bill.

The migration script can therefore copy each history as it stands. Thinking is stable on both the Claude API and Microsoft Foundry. A dropped block does mean that the model doesn't get that earlier reasoning.